An operations analyst, Leila, is building an inventory of her company's skills and wants to know which columns she can fill. In particular she needs to see when each skill was made and when it last changed.

The `anthropic_beta_skills` data source in the Anthropic Terraform provider (`anthropics/anthropic`, public beta) returns a list called `items`. Every entry has six read-only attributes: `id`, `display_name`, `latest_version_id`, `source`, `created_at` and `updated_at`. The two dates are strings holding ISO 8601 timestamps. `created_at` records when the skill was created, and `updated_at` records when it was last updated.

```hcl
data "anthropic_beta_skills" "all" {}

output "inventory" {
  value = [for s in data.anthropic_beta_skills.all.items : {
    id      = s.id
    name    = s.display_name
    created = s.created_at
    updated = s.updated_at
  }]
}
```

Because the attributes are read-only, Leila can report on them here but cannot set them.